Who reviews what before work goes out is recorded by Anthropic's legal-clinic plugin when a clinic uses a formal review queue; the alternative is informal supervision, and that choice lives under Supervision style. The primary state, courts, agencies and path to local rules are kept under Jurisdiction. Identifying details, meaning clinic name, host school, faculty lead, active practice areas and limits on case types, belong to the section called Clinic profile. All three can be edited with `/legal-clinic:customize`.